A publisher's tool has Claude assemble a long product catalog. When the work stops partway, the developer resends the conversation so it can carry on, but the draft files made during the first stretch have vanished.

The cause is a missing container ID. Agent Skills (folders of instructions, scripts and resources) run through the code execution tool in the Claude Messages API, and a `stop_reason` of `pause_turn` signals that the API paused a long-running Skill operation. A continuation request without the container ID runs in a new container, and files from earlier in the turn are lost. The ID belongs in the same `container` object as the Skills. With the Anthropic Python SDK, the value passed as `container` looks like this:

```python
container = {
    "id": response.container.id,
    "skills": [{"type": "anthropic", "skill_id": "pdf", "version": "latest"}],
}
```

The continuation also passes the paused response back as-is in `messages` and includes the code execution tool.